**An unexpected permission value never runs a Managed Agents custom tool**

Only an explicit `allow` makes the Python reference loop for Claude Managed Agents (Python 3.11+, `anthropic` 2.19.0+) execute a tool, and only when the call is an `agent.custom_tool_use` event. Built-in and MCP calls are never executed by this client, though `ask` triggers a user prompt for them just as for custom ones. A `deny` or closed state means no action. Should a custom call hold some other value, the loop raises a `RuntimeError`. The value tested is the state recorded from session events or, where none exists, the call's `evaluated_permission`.

```python
state = states.get(call.id, call.evaluated_permission)
```